`send(new_messages: list[BetaMessageParam]) -> BetaMessage` is the signature of the single function that you write to manage a message thread by hand in Python (beta, Claude Messages API). Its body covers creating the thread, continuing it, replaying the full conversation in a new thread, and falling back to requests without `thread`. Both types are imported from `anthropic.types.beta`. Callers supply nothing but the new turn.

```python
from anthropic.types.beta import BetaMessage, BetaMessageParam

reply = send([{"role": "user", "content": "How long does standard shipping take?"}])
```